**Team plan admin here. Do I have to enable Claude's verification-code finding, and where's the control?**

You don't have to enable it. On Team plans, having Claude find verification codes is on by default, and admins can turn it off in Organization settings. The feature applies when a site asks for a two-step verification code partway through a browser task: Claude finds the code in a connected app, such as the user's email, and fills it in once the user gives their OK. Anthropic's Claude changelog announced the feature's general availability on Team plans, along with the default-on setting and the admin control, on December 18, 2026.